An extra layer of oversight for accuracy comes from showing Claude's output to the user, who validates and accepts it. Anthropic's case study reports this step in four settings: messages from VinSolutions CRM, listings on Autotrader Private Seller Exchange, website content from Dealer.com managed services, and dataset descriptions for internal data governance. All four are systems belonging to Cox Automotive.